**Bun and Deno proxy config side by side?**

*Anthropic TypeScript SDK, proxy listening at `http://localhost:8888`. Need both versions.*

Both go through `fetchOptions` on the client. Bun accepts the address directly as a string under the `proxy` key:

```typescript
const client = new Anthropic({
  fetchOptions: { proxy: "http://localhost:8888" }
});
```

Deno takes one more step. Create an HTTP client that knows the proxy address, then pass that object under the `client` key. The SDK import in Deno uses the `npm:` prefix:

```typescript
import Anthropic from "npm:@anthropic-ai/sdk";

const httpClient = Deno.createHttpClient({ proxy: { url: "http://localhost:8888" } });
const client = new Anthropic({
  fetchOptions: { client: httpClient }
});
```

Notice where the word `proxy` sits in each. On Bun it is a key of `fetchOptions` and holds a string. On Deno it is a key of the argument to `Deno.createHttpClient` and holds an object with a `url` field.